`first_id`, `last_id` and `has_more` are the cursor fields that paginate the Compliance API's List chats endpoint for Claude Enterprise organizations. Results are sorted ascending by the `order_by` field, whose default is `created_at`, so the oldest chats appear first; chats that tie are ordered by `id`. Sending a response's `last_id` as `after_id` on the following request advances the walk toward newer chats.